**Floor schematic in Claude for Manufacturing artifacts**

The floor schematic is the plant's floor redrawn as a component of the Claude for Manufacturing artifact style guide. It is a single inline SVG built in code, with its numbers baked in. The `viewBox` comes from the layout's `Aspect`, and the drawing is set to `width: 100%` inside an `overflow-x: auto` wrapper. Its rules and states are kept in `../skills/daily-production-report/reference/floor-schematic.md`.

```html
<div class="floor-scroll"><svg viewBox="0 0 1600 1000" role="img" aria-label="Fairview floor view">…</svg></div>
```